**config.json in the Zoom Video SDK Windows samples**

`config.json` is the configuration file that each Zoom Video SDK Windows sample uses, according to the Zoom plugin's samples reference. It has four fields: `jwt`, which holds the JWT token, along with `session_name`, `password` and `user_name`. In the example the reference gives, the password is an empty string, the session is called `test-session` and the user name is `Bot`:

```json
{
  "jwt": "your-jwt-token",
  "session_name": "test-session",
  "password": "",
  "user_name": "Bot"
}
```